**Chat conversations and Gmail approvals**

**Chat** is one of two options, alongside **Cowork**, that Claude's message box may show. When both appear, a conversation started in Chat doesn't have the **Permission mode** setting. Claude follows the Gmail connector's **Tool permissions** there, which are the per-tool choices **Needs approval**, **Always allow** and **Blocked** found by selecting **Gmail** in your connectors list.